# Tracing one model call from Azure Kubernetes Service to Microsoft Foundry

Follow a single call made by a self-hosted Claude Managed Agents server on Azure Kubernetes Service (AKS). The agent names `claude-opus-5-6`, and the server's settings are:

```yaml
inference:
  provider: foundry
  foundry:
    resource: my-resource
  model_id_overrides:
    claude-opus-5-6: team-a-opus
```

**Where does it go?** `provider: foundry` selects Microsoft Foundry. The `resource` value identifies the Foundry resource and fills the first position in the hostname pattern `<resource>.services.ai.azure.com`.

**What does it ask for?** Foundry requests name a deployment, and the server normally uses the model ID as that name. This team called its deployment `team-a-opus`, so the override sends that name in place of `claude-opus-5-6`. A deployment named exactly like the model ID would need no entry.

**Who is calling?** Foundry accepts an API key or Microsoft Entra ID, both taken from the server's environment. This install leaves `ANTHROPIC_FOUNDRY_API_KEY` unset, so the server requests an Entra ID token. Three kinds of identity can supply one: a service principal, a managed identity, or an AKS workload identity.

**Which identity applies here?** A service principal relies on `AZURE_TENANT_ID`, `AZURE_CLIENT_ID`, and `AZURE_CLIENT_SECRET`, but the Kubernetes server chart passes no Azure variables. The team uses workload identity: `server.serviceAccountName` names a service account carrying the annotation given in the chart's `values.yaml`, and `server.azureWorkloadIdentity` is `true`, which AKS requires.

**Is the call permitted?** The identity must hold an Azure role on the Foundry resource that allows calls to its model deployments.